A furniture assembly helper offers a "look up part number" tool at the start of a chat, then removes that tool definition from later requests once the customer's shelf is identified. After a move to Claude Opus 5.6, the next turn fails with a 400 error reading "bound to a different conversation."

When a Messages API request sends back a thinking block, which holds the model's earlier reasoning, the API verifies that the system prompt, tools, and messages preceding it are unchanged. Dropping a tool alters that prefix, and on Claude Opus 5.6 a failed check returns this error by default. An identical request might succeed on Claude Opus 5.5, so the habit can go unnoticed until the switch. The helper should leave its tools, system prompt, and earlier messages untouched, and resend empty thinking blocks too, since omitting one can also fail the check.